**Defining a code reviewer for Claude Code in one Markdown file**

To give Claude Code a reviewer with its own instructions, tools, and model, write the settings as YAML at the very top and the instructions as Markdown below:

```markdown
---
name: code-reviewer
description: Reviews code for quality and best practices
tools: Read, Glob, Grep
model: sonnet
---

You are a code reviewer. When invoked, analyze the code and provide
specific, actionable feedback on quality, security, and best practices.
```

Everything enclosed by the two `---` lines is frontmatter, which configures the agent. The text beginning "You are a code reviewer" serves as its system prompt. Saved as `.claude/agents/code-reviewer.md`, this is a subagent file.